**Q: How does Claude decide whether to call one of my tools? Is it just matching on the tool's name?**

No. In tool use with the Claude Messages API, Claude decides whether to make a tool call by reading the user's request and each tool's description.

The two fields have different jobs in a tool definition, the JSON block you send in the `tools` list of each request. The `name` is what Claude calls the tool by, for example `lookup_project_status`. The `description` is plain text that you write and Claude reads, such as "Returns current facts about a single Meridian project", followed by guidance on when to use the tool. (Meridian is a fictional consultancy from a Claude Academy example.) If Claude picks badly, put your effort into the description, which does the most of the definition's four parts.